"Scaffold limitations are separated from model limitations" is a harness check in the audit checklist of Anthropic's eval-audit-and-sweep skill. The scaffold is the setup an agent is run in, including its tools, budgets, retry policy and prompt template. According to the checklist, a missing tool, an overly tight step or turn budget, a retry policy that gives up early, or a prompt template that drops part of the context can each look like a capability gap from the outside. Where practical, it says to vary the scaffold while holding the model fixed, or vice versa, so that results are attributed to the right layer.